`egress.mode`, the value in `cma-values.yaml` that controls what sandboxes can reach in self-hosted Claude Managed Agents on Kubernetes, should be chosen before you run real sessions. After a change to or from `closed` or `gateway`, existing sandboxes stop working. Replacing those sandboxes deletes their `/workspace` files. The three modes are `closed` (the default), `gateway`, and `publicInternet`.